A revenue accountant whose admin controls plugins may find that a finance plugin has not been made available in Claude Cowork. That does not block extracting ASC 606 fields from executed contracts: the prompt asking Claude to fill the revenue recognition intake sheet and flag nonstandard deals runs with no plugin installed. The setup step that can be skipped in this case is adding the Finance plugin.